Which models require the `aws_review` account retention mode on Amazon Bedrock? The question comes up for a platform whose end customers include some that aren't on Enterprise Frontier Safeguards (EFS), the feature that keeps retained prompts and responses in customer-controlled storage. The mode is set with `aws bedrock put-account-data-retention` in every Region the platform uses, and the models that call for it, when served to those non-EFS customers, are Claude Opus 5.6 and the Claude Fable models.